Before rolling a new analytics plugin out to his team, the head of e-commerce at a bicycle retailer wants to know what it contains beyond one tool per ad network.

Adspirer Marketing Analytics & Attribution, listed in the Claude marketplace, has eight tools besides those named for each platform it reads:

```
audit_conversion_tracking
diagnose_funnel
competitor_ads_research
get_campaign_performance
get_meta_campaign_performance
get_connections_status
get_usage_status
get_tool_schema
```

The first three names match features that the listing describes: conversion-tracking audits, conversion-funnel diagnosis and competitor ad research. Two names refer to campaign performance, `get_campaign_performance` and `get_meta_campaign_performance`. The last three, `get_connections_status`, `get_usage_status` and `get_tool_schema`, complete the group.

These sit alongside eleven platform tools such as `google_ads_analytics` and `google_tag_manager`. None of the plugin's tools can create, modify, pause or spend anything, because the connector is read-only by design.